**Approving a Linked billing app again with other scopes**

Re-approval with other scopes is one of the ways a Linked billing connection ends, but it leaves the customer linked. Linked billing is the Claude Platform beta feature that bills an app's Claude API requests to a customer's Claude organization. When the customer approves the app again and the scopes differ, a new connection replaces the old one. Anthropic sends the customer's Admin and Billing members no email about the replacement.